**When a Slack DM with Claude returns an environment error**

A direct message between you and Claude alone depends on your own account, not your organization's. Claude Tag may be unable to resolve an environment for that conversation, and in that case Claude answers with an error. Mentioning Claude once more is the thing to try first. The wording that identifies this case is "I couldn't find a Claude Code environment for your account".